An evening law student who works days as a paralegal keeps fooling himself: he glances at a rule and feels that he knows it. He wants to be made to answer before he sees anything. Running `/law-student:flashcards` in `--drill` mode, part of the law-student plugin in Anthropic's claude-for-legal repository, takes each card through five steps:

1. Claude shows the question and waits.
2. He answers, or types "skip" or "don't know".
3. Claude shows the answer.
4. He grades himself `right`, `partial`, `wrong` or `don't know`.
5. The card's bucket (its stage: new, learning, review or mastered) and its next review date are updated from that grade.

The assessment in step four is his own, and it determines when the card returns.